**Step 3 of the prompt eval workflow: feed through Claude**

Step 3 of the prompt evaluation workflow in Claude Academy's Claude with Amazon Bedrock course runs the test inputs through the model. You take a record from the evaluation dataset (the collection of sample inputs), merge it with the prompt template to make a complete prompt, send that prompt to Claude and keep the response. The process repeats for every record. In the course's example, the question "What's 2+2?" came back with the response "2 + 2 = 4".